Two weeks after building a comparison page for a museum audio-guide script writer, its developer finds it in an old chat thread and cannot tell which run it describes or when it was made. The page starts directly with a table.

A custom page made alongside `report.html` in the Claude API eval and hillclimb workflow identifies itself at the top. The header gives the flow (the eval being run), cases x reps (how many test cases and how many repetitions of each), the grader and the model, listing whichever of these exist yet. It adds the build time and one plain sentence on what the page shows. Where the page shows a score, it says what that score measures and which way is better. An early page made before any grader exists leaves the grader out and still states its build time and purpose.